**How to Receive Session, User and Media Events in the Zoom Video SDK for Linux**

These steps follow the Video SDK Linux architecture guide in the Zoom plugin for Claude, found in Anthropic's knowledge-work-plugins repository.

**1. Create the main SDK object.** The Linux SDK organizes its features as a singleton hierarchy. `CreateZoomVideoSDKObj()` returns the `IZoomVideoSDK*` at the top, and feature helpers are later retrieved from that pointer.

**2. Derive a class from `IZoomVideoSDKDelegate`.** The SDK reports events by calling back into application code. A delegate is the class that implements those callbacks, and this interface is the main one.

**3. Override the session and user callbacks.** `onSessionJoin()` and `onSessionLeave()` take no arguments, while `onError` carries an error code and an integer detail code. When people arrive or depart, `onUserJoin` and `onUserLeave` pass a user helper and a list of users.

**4. Override the media status callbacks.** The video and audio versions pass their own helper and a vector of users. The share version passes the share helper, one user and a share action.

**5. Register the delegate** by passing an instance to `addListener`.

```cpp
class MyDelegate : public IZoomVideoSDKDelegate {
public:
    virtual void onSessionJoin() override { /* Session joined */ }
    virtual void onSessionLeave() override { /* Session left */ }
    virtual void onError(ZoomVideoSDKErrors errorCode, int detailErrorCode) override { /* Error occurred */ }

    virtual void onUserJoin(IZoomVideoSDKUserHelper*, IVideoSDKVector<IZoomVideoSDKUser*>*) override { /* Users joined */ }
    virtual void onUserLeave(IZoomVideoSDKUserHelper*, IVideoSDKVector<IZoomVideoSDKUser*>*) override { /* Users left */ }

    virtual void onUserVideoStatusChanged(IZoomVideoSDKVideoHelper*, IVideoSDKVector<IZoomVideoSDKUser*>*) override { /* Video status changed */ }
    virtual void onUserAudioStatusChanged(IZoomVideoSDKAudioHelper*, IVideoSDKVector<IZoomVideoSDKUser*>*) override { /* Audio status changed */ }
    virtual void onUserShareStatusChanged(IZoomVideoSDKShareHelper*, IZoomVideoSDKUser*, IZoomVideoSDKShareAction*) override { /* Share status changed */ }

    // ... many more callbacks
};

IZoomVideoSDK* video_sdk_obj = CreateZoomVideoSDKObj();
video_sdk_obj->addListener(new MyDelegate());
```

The class shows only a selection of the interface's many callbacks.